**I assumed leaving ultracode on all day in Claude Code was harmless, but I'm hitting my plan's limits earlier. Is it related?**

Very likely. Ultracode has Claude plan a dynamic workflow, a script orchestrating many subagents, for each substantive task. One request can become several workflows in a row, such as one to understand the code, another to make the change, and a third to verify it. Because this applies to every task in the session, each request uses more tokens and takes longer than the same request without a workflow.

On a subscription plan, those tokens count against your usage limits, so a session with ultracode on reaches a session or weekly limit sooner than the same work with it off. When you return to routine work, run `/effort ultracode off`.